# Troubleshooting: `Cannot tell whether the resource exists` on Amazon Bedrock

**Applies to:** the Anthropic Terraform provider with `platform = "bedrock"`, which manages Claude Managed Agents on Amazon Bedrock.

## Symptom

A run that reads or deletes a resource stops with this message:

```
Cannot tell whether the resource exists
```

The resource remains in Terraform state afterward.

## Causes

Two conditions produce the error:

- Your AWS account doesn't have Claude Managed Agents in the region set in `aws_region`.
- The Amazon Bedrock project named by `workspace_id` doesn't exist.

The second cause is easy to miss. On this platform, `workspace_id` holds either `default` or a project ID beginning with `proj_`, and leaving it out means `default`. The provider performs no check that the project exists, so a mistyped ID isn't validated. It won't fill the gap either, since it creates neither Amazon Bedrock projects nor IAM roles.

## Fix

1. Compare `aws_region` with the region where your account has Claude Managed Agents.
2. Compare `workspace_id` with the project you intend to use.
3. Correct whichever is wrong and run the same command again.

Don't reach for `terraform state rm` to clear the message. The error says only that the provider couldn't determine whether the resource is there. Use that command only if the resource is gone.

## Other reasons a Bedrock run stops

Two credential problems also halt the provider, and they are separate from this error. One is an exported `AWS_BEARER_TOKEN_BEDROCK`. Claude Managed Agents doesn't accept an Amazon Bedrock API key, so unset the variable. The other is AWS credentials that don't belong to the account in `aws_account_id`, a check that also applies on Claude Platform on AWS (`platform = "aws"`).